**Q: What happens, in order, once canva-creator starts making designs?**

Design generation is Stage 3 of the canva-creator skill in Anthropic's small-business plugin. Before any Canva API call in that stage, the skill has Claude re-read the posting calendar and drop every row whose `Path` column is not `Canva (social)`, so email rows never pass through.

The remaining rows are handled one at a time, with 3 candidate designs per row unless the owner chose another number at pre-flight. Each row follows the same loop: generate the candidates, verify them, export them, check them visually, retry any failures, present them, wait for the owner's pick, and move to the next row.